The webhooks answer pattern in the Zoom plugin's rest-api skill, part of Anthropic's knowledge-work-plugins repository, has two parts. Claude is to recommend an event-driven architecture, in which the integration reacts to webhook events, over polling, in which it repeatedly asks the Zoom REST API for changes. Claude is also to show the signature and verification steps for webhooks along with their typical pitfalls.